**Q: We have a Claude Code hook that checks tool calls through a local MCP server. If I switch off Allow local MCP servers in the Enterprise Admin Console, does everything just get blocked?**

Only in one case. With the server stopped, the check doesn't run. If the hook sets `onFailure` to `block`, Claude Code refuses every call the hook matches. Otherwise, calls run without a prompt whenever the permission rules or the permission mode allow them. Interactive terminal sessions start in Auto mode by default unless **Allow Auto mode** is off, so take that into account.

To keep the check, add the server's exact command as a `serverCommand` entry in `allowedMcpServers`, in the JSON on the console's **Claude Code** page. The switch requires Claude Code 2.1.335 or later.